An engineer auditing Claude API spend wants to write down a cache multiplier, a monthly dollar estimate and a published savings result. None of the three should be entered in the report or committed to code yet. Each first needs a current reference from Anthropic. The multiplier and the per-model rates behind the dollar estimate come from the Pricing page. The measured result, as well as Anthropic's starting-model recommendation, comes from the Cost Optimization page. The audit consults both pages before it sizes anything.